**Marketplace rules: one fence for every seller**

The marketplace rules in the commerce-merchant-operations skill, part of the commerce-builder plugin in Anthropic's anthropics/commerce-agents repository, say that content from many sellers passes through the one fence. The fence is the wrapper around tool results; in the reference merchant agent every tool result comes back inside `MERCHANT_FENCE`, from `merchant_agent/fencing.py`. The rules provide no per-seller label, and no seller's text escapes the fence.